Version control works on files, so putting Claude Managed Agents resources under it means representing them as files first. An agent can be a file like `./agents/summarizer.md` in your repository, and environments and other Claude Managed Agents resources can be stored as files too. The `ant` CLI, the command-line tool for the Claude API, handles this way of managing resources as code with the command `ant apply`.